Twenty tools appear on the Claude marketplace page of one MCP server for open data portals based on CKAN, and four of them deal with datasets and resources. Two carry "package" in their names, `ckan_package_search` and `ckan_package_show`, while the remaining pair is `ckan_find_relevant_datasets` and `ckan_list_resources`. The plugin that lists this set is CKAN MCP Server.